**Must I set up Claude Managed Agents before I can use message threads? I saw threads mentioned there.**

What you saw in Claude Managed Agents are session threads, a different feature that happens to share a word. Message threads belong to the Messages API. You control them with the `thread` parameter on a Messages request, together with the beta header `message-threads-2026-08-12`.

The first request sends the full conversation with `"thread": {"type": "create"}`. Later ones send only the new messages with `"thread": {"type": "continue", "previous_message_id": "<previous id>"}`, and the API rebuilds the conversation before it calls the model. When you read about either feature, check which product it names, because session threads and message threads are not interchangeable terms.